A middle school technology coach hears that the school's AI tutoring product has added crisis monitoring. She wonders whether she must now teach several hundred students to open yet another app.

If the product is MagicSchool, the K-12 AI platform, no separate app is involved. Keanon O'Keefe, MagicSchool's Senior Product Manager for AI Trust, Safety, and Quality, said in a Q&A with Anthropic that the safety moderation layer was rolled out as part of the existing interface. It brought better signals and responses for crisis, and in his words it is "not a separate, bespoke tool for students." O'Keefe also said MagicSchool uses Claude to power its student-facing AI experiences, which include but are not limited to tutoring tools, study tools and chatbots. Students at the coach's school keep using the interface they already know.